Cursor advancement during quiet periods is a feature of the Model Context Protocol (MCP) Events extension (SEP-3415, created 2026-10-05). The cursor is the client's opaque resume position, and each delivery mode keeps it current when no events occur. In push mode the heartbeat carries it, in webhook mode the refresh response carries it, and poll returns it on empty results. This keeps the cursor from aging past the upstream's retention window, which would yield a spurious `truncated: true`, the signal that events were skipped. Existing periodic messages are reused, so no new traffic is added.